**`XLOOKUP`, `XMATCH`, `SORT`, `FILTER`, `UNIQUE` and `SEQUENCE` in the xlsx skill**

These six Excel functions are ones that Anthropic's xlsx skill tells Claude never to use. The LibreOffice in the skill's runtime cannot evaluate them. Even a LibreOffice that can evaluate them fills only the top-left cell of the result, because a file written by openpyxl carries no spill metadata. The skill supplies replacements: `INDEX`/`MATCH` handles lookups, and sorting, filtering and de-duplicating are done in Python before the cells are written.